# Design note: an admin screen for Claude API telemetry destinations

This note maps the controls of an internal admin screen onto the Claude API. A telemetry destination is an OTLP/HTTP endpoint that receives OpenTelemetry spans from the workspaces it covers. Every control calls `POST /v1/organizations/telemetry_destinations/{destination_id}` with the destination's `tdst_...` ID. That endpoint changes settings, state or workspace coverage and returns the `TelemetryDestination` object, which the screen uses to redraw itself.

**Name box.** The text maps to `display_name`, which allows 1 to 255 characters. An emptied box sends `null`, which is how the name is cleared.

**Delivery switch.** Off sends `{"state": {"type": "disabled"}}`, and on sends `{"state": {"type": "enabled"}}`. The confirmation dialog for turning it off states that spans produced during the disabled period aren't delivered afterward. Disabling a destination that is already disabled preserves its `reason`. Turning the switch on restarts deliveries without resetting `delivery_health`, so the screen doesn't blank its health panel.

**Traces panel.** Saving sends a `traces` object with only the edited settings, because omitted ones keep their stored values. A separate "Restore defaults" button sends `{"traces": null}`, which sets all traces settings to their create defaults.

**Workspace picker.** The selection maps to `workspaces`, in the same form that creation uses. The picker is read-only when the destination's list has more than 750 workspaces. In that case the API refuses an update that changes the scope's type or that sends `workspace_ids`, so the screen also leaves `workspaces` out when saving the other controls.